A crossword-hint service has one function that assembles HTTP headers for every call to Claude. It was written for Amazon Bedrock and has no notion of which workspace a request belongs to. The developer has updated the hostname and model names for Claude Platform on AWS, the Claude API operated by Anthropic through AWS, and is reviewing what else that function must send.

One header is new. Claude Platform on AWS requires `anthropic-workspace-id` on inference and resource requests:

```
anthropic-workspace-id: <your workspace ID>
```

Neither Bedrock integration uses it. It does not apply to `bedrock-mantle` (the Messages API on Bedrock) or to `bedrock-runtime` (InvokeModel and Converse), which is why the old code lacks it. The shared header function is a sensible place to add it, so that hint-generation calls and resource requests sent to `aws-external-anthropic.{region}.api.aws` all carry the value.